**Q: What is the On-Call Kit on Anthropic's GitHub, and is it a supported product?**

The On-Call Kit (repository `anthropics/oncall-kit`, Apache-2.0 licensed, copyright 2026 Anthropic PBC) puts Claude in a team's Slack incident channel. When an alert fires, the kit has Claude investigate and post a first-pass diagnosis with a link behind every claim. A human decides what to do. Claude then watches the fix land and writes down what was learned, so the next incident starts with that knowledge.

On support, the README carries this label: "Reference implementation. Not maintained and not accepting contributions." You can use it under its license, but by its own statement it is not maintained and does not take outside contributions.